Client ID Metadata Documents and pre-registration cover opposite starting situations in Model Context Protocol (MCP) authorization, version 2026-07-28. Client ID Metadata Documents, where the client is identified by an HTTPS URL pointing to its JSON metadata, fit the case in which client and server have no prior relationship, which is the most common scenario. Pre-registration, where the client uses static credentials that were set up beforehand, fits the case in which the two already have an existing relationship.